If your sandboxes run somewhere other than Kubernetes, you can write a script that launches one and let the `ant` CLI claim work and call it; Claude Managed Agents (beta) calls this the spawn script setup, and it works on any platform. To have your own code handle claiming as well as launching, use the SDK poller. To have Anthropic's dispatcher claim work and start a pod per session on your cluster, use the Helm chart on Kubernetes. All three give every session its own self-hosted sandbox.